Claude Sonnet 5 uses a new tokenizer, the component that splits text into tokens. The same text counts as about 30% more tokens than on Claude Sonnet 4.6. On the Claude API, Claude Sonnet 5 also provides high-resolution vision (2576px), a context window of 1M tokens, and a maximum output of 128K tokens.